**Q: Made a brand-new Claude API key, added the direct browser access header, and my page still gets a 401. What else could reject it?**

Read the error message. If the 401 `authentication_error` begins with `CORS requests are not allowed for this Organization`, the credential can be perfectly valid, and the cause is an organization or workspace setting that blocks browser requests. Legacy zero data retention (Legacy ZDR) and HIPAA readiness are among those settings. Sending `anthropic-dangerous-direct-browser-access: true` doesn't get past the block, and no Claude Console setting overrides it. The block applies only to requests that include an `Origin` header, so move the call to your back end and create a new request to the Claude API there.